# Review Questions for Zoom Meeting SDK for Web Join Code

The partner-built Zoom plugin in the anthropics/knowledge-work-plugins repository includes a skill called `zoom-meeting-sdk-web`. It documents the Zoom Meeting SDK for Web, which has a full-page option named Client View and an embeddable option named Component View. The questions below apply the skill's guidance to the code that joins a meeting.

**Is the password parameter spelled correctly for this view?**
The skill puts this first among its key gotchas, because the two views differ by a single letter's case. In Client View the parameter is `passWord`, with a capital W. In Component View it is `password`, all lowercase.

**Does the code match the view's API style?**
The skill's quick reference gives callbacks as the style for Client View and Promises as the style for Component View. Promise-based join code should therefore carry the lowercase `password` field, while callback-based join code should carry `passWord`.

**Is the meeting external?**
The skill flags a March 2026 authorization change: apps joining external meetings need OBF or ZAK tokens. It also counts missing OBF/ZAK requirements for meetings outside the app account among the common failure points of a Component View integration. The skill's topic index points to its "authorization requirements 2026 update" material for OBF tokens.

**Are these checks independent?**
They concern different things. Password spelling and API style follow from the view that the app uses, whereas the token requirement of March 2026 is stated for apps that join external meetings.